**MCP App carousel cards on mobile**

Carousel cards in an MCP App, an interactive interface within a Claude conversation, are optimized for horizontal swipe on mobile. Designers should plan for thumb reach by keeping primary actions in the lower portion of each card. They should also let the next card peek into view, which signals to the user that the row scrolls.